Keyword matching is how a coworking space currently scores its suggestion-box notes, and it marks "not bad at all" as a complaint. Nobody needs the scores instantly; a monthly run is enough.

The Message Batches API suits bulk labeling, since it processes requests asynchronously at 50% of standard prices. Anthropic's end-to-end Python example sends one request per text, numbers the IDs with `custom_id=f"classify-{i}"`, and asks for a single word:

```python
import anthropic
from anthropic.types.message_create_params import MessageCreateParamsNonStreaming
from anthropic.types.messages.batch_create_params import Request

client = anthropic.Anthropic()
notes = ["Not bad at all.", "The printer is always jammed."]

requests = [
    Request(
        custom_id=f"classify-{i}",
        params=MessageCreateParamsNonStreaming(
            model="claude-haiku-5-5",
            max_tokens=1024,
            output_config={"effort": "low"},
            messages=[{
                "role": "user",
                "content": f"Classify as positive/negative/neutral (one word): {text}"
            }]
        )
    )
    for i, text in enumerate(notes)
]
batch = client.messages.batches.create(requests=requests)
```

The limit is 1024 even for one word because Claude Haiku 5.5 thinks by default, and thinking counts toward `max_tokens`.